Services where a customer can have several accounts need to know which account an agent's access token is for. With workload authorization grants, the beta JWTs from Claude Managed Agents, the answer comes from `aud_tenant`. Once your authorization server relies on that value, a grant missing it must be turned down. The named account has to be owned by the customer behind the grant's `iss` URL, and the token you issue is for that account.